Two deliverables, each with its own rubric, cannot be pursued as simultaneous outcomes in a single Claude Managed Agents session (the feature is in beta), because the limit is one outcome at a time. A developer who wants a financial model first and a written summary second defines the model as the first outcome and watches for its terminal `span.outcome_evaluation_end` event. After that event arrives, a fresh `user.define_outcome` event starts the summary as the next outcome in the chain.